For a trivia feature in a football fan app, the product owner wants the model whose built-in knowledge reaches furthest forward, and assumes the most expensive one must be the freshest.

Price and recency don't line up in the current Claude lineup. The figure to compare is the reliable knowledge cutoff, the date through which a model's knowledge is most extensive and reliable. Claude Opus 5.6 and Claude Sonnet 5.6 both reach October 2026. Claude Fable 5.2, the highest priced at $8 / $40 per million input/output tokens, stops at June 2026, the same as Claude Haiku 5.5. Questions about matches from July to October 2026 therefore fall inside the reliable range of Opus 5.6 ($4 / $20) and Sonnet 5.6 ($2 / $10) but outside that of Fable 5.2 and Haiku 5.5.